A solar installer agrees with most of a suggested deal cleanup but doubts one edit: the customer's promised signing date sounds too hopeful. Must he accept everything or nothing? The cleanup example for crm-autopilot, a skill in Anthropic's Small Business plugin, shows selective approval. The skill offers items 1, 2, 4 and 6 from its review list, where item 4 would move the HubSpot close date property `closedate` from May 15 to June 15. The user replies: "Yes to all except 4 — leave close date alone, she might be optimistic."

The skill honors that exact selection. It logs the email and the meeting, updates the next-step property `hs_next_step`, and creates and associates the new contact. It does not update `closedate`, and its report says "Close date unchanged per your call."